**Q: I registered my Google Cloud bucket with the Admin API and assumed another endpoint would hand me the Terraform. Where do I get it?**

That file comes from the Claude Console, even when you script the rest of customer-owned storage for Enterprise Frontier Safeguards (beta). Follow these steps:

1. Open the Data retention page (https://platform.claude.com/data-controls/retention) and select **Organization** at the top. Confirm that you're in the Anthropic organization that registered the bucket.
2. Next to the bucket you registered, click **Finish setup**.
3. Choose **Terraform** and enter your Google Cloud project's ID.
4. Download `customer-bucket-setup-gcs.tf` into an empty folder.

The dialog also displays the two `terraform` commands filled in with your own values, and you run them from that folder.